Code deployed today may later receive words it was never written to expect from the Claude Tag API, the beta API with which Claude Enterprise organizations manage Claude Tag in Slack. Such a value must not make the client fail, so accept it as an ordinary string. For an error, let the HTTP status of the response decide what to do when the code means nothing to your handler. The fields that might gain values without notice are several `type` fields and `error.details.error_code`.